**Where does Claude Desktop put the worktrees for Code tab sessions, and can I move them out of my project directory?**

By default, these isolated Git copies of your project are stored under the project root:

```
<project-root>/.claude/worktrees/
```

A custom directory is possible, and the setting to change depends on the session type. For local sessions, set **Worktree location**, found in **Settings > Code** or **Settings > Claude Code**. For SSH sessions, set **Worktree folder** on the SSH connection itself. The two settings have different names and live in different places, so if you run both kinds of session, configure each one.